**Backups in a text editor tool implementation**

A backup is a saved copy of a file, taken before the developer's application applies a change that Claude requested through the Claude API text editor tool (`str_replace_based_edit_tool`). Implementations should create backups before making changes. For important files the rule is firm: always back them up before allowing edits. The copies make it possible to recover from mistakes.